After adding a second, better-fitting trust entry for its itinerary builder, a travel-planning startup expected Anthropic to notice that the worker's identity token matched the new entry and switch over automatically. The worker kept being checked against the old one.

Workload Identity Federation has no implicit rule search. Anthropic evaluates federation rules by ID: the client specifies which rule to use in the exchange request, where its JWT is traded for a short-lived Claude API access token. Anthropic then verifies that the JWT satisfies the match criteria of that particular rule.

To move over, the developer updates the worker so that its exchange request names the new rule's `fdrl_...` ID. The same logic helps with debugging. When one issuer has many rules and an exchange is rejected, the rule to compare with the JWT's claims is the one the request named, since no other is tried.